Claude Managed Agents follow their own procedure when an agent is moved to a new model such as Claude Opus 5.6. The Claude Opus 5.6 migration steps about model IDs, thinking block rules and request settings that return errors are written for Messages API code and don't cover Managed Agents. For an agent, use the Managed Agents steps for moving an agent to a new model.